Version numbers are written by release automation and aren't edited by hand. In a repository without `.version-manifest.json`, the automation builds `CHANGELOG.md` and the version files from commit subjects, so manual changes get overwritten or clash with the release PR. Where PRs add changelog entries instead, a maintainer picks the next version with a one-line file containing a number above the current version:

```
2.0.0
```

The anthropic-sdk-rust `CLAUDE.md` names that file `.changelog/version` and exempts a PR containing nothing else from needing an entry.